Ravi, a voice engineer at a telecom provider, is wiring his company's systems to Zoom and sees two similar-looking lists of numbers. He needs to know which path takes changes. Under the Provider Exchange tag of the Zoom Phone API, `/phone/peering/numbers` supports four methods, while carrier peering phone numbers are listed on a separate path.

```
GET    /phone/peering/numbers           listPeeringPhoneNumbers
POST   /phone/peering/numbers           addPeeringPhoneNumbers
PATCH  /phone/peering/numbers           updatePeeringPhoneNumbers
DELETE /phone/peering/numbers           deletePeeringPhoneNumbers
GET    /phone/carrier_peering/numbers   listCarrierPeeringPhoneNumbers
```

Listing, adding, updating and removing peering phone numbers all use one path with no ID in it, so the HTTP method selects the action. The `carrier_peering` path has only a GET operation in this tag. The Zoom plugin in Anthropic's knowledge-work-plugins repository inventories all five, under the base URL `https://api.zoom.us/v2`.